A BI developer at an energy utility wants to review what Claude produces after the interview about their warehouse, and she needs to know which file will hold what.

A skill generated by the data-context-extractor skill, from Anthropic's Data Analyst plugin, has this layout:

```
[company]-data-analyst/
├── SKILL.md
└── references/
    ├── entities.md          # Entity definitions and relationships
    ├── metrics.md           # KPI calculations
    ├── tables/              # One file per domain
    │   ├── [domain1].md
    │   └── [domain2].md
    └── dashboards.json      # Optional: existing dashboards catalog
```

The top folder carries the company's name. SKILL.md sits at its root, and everything else is under `references/`. To check how a customer is defined she opens entities.md; to check a KPI formula, metrics.md; for billing or outage tables, the matching domain file in `tables/`. The dashboards.json catalog of existing dashboards is optional.